**Our dashboard shows one average latency across all Claude API calls. Is that good enough to decide what to optimize?**

Only if the application has a single kind of traffic. Where it has more than one, such as an interactive path and a nightly job, one blended number misleads. Split the traffic, then profile, rank and report each kind separately. Each ends up with its own breakdown of where the time goes, its own ordered list of candidate changes and its own results. The fitting changes can differ: streaming suits the interactive path where a person watches the response arrive, while it isn't relevant to a nightly job nobody watches. With just one kind of traffic, there is nothing to split.